**Q: What's Claude Tag, and how does it relate to Claude Code in the cloud?**

Claude Tag is an @Claude that lives in Slack and is managed by your organization. Its link to Claude Code is the infrastructure: Claude Tag runs on the same cloud infrastructure that Claude Code cloud sessions use. A cloud session is a Claude Code session that runs in the cloud, and you start one from claude.ai/code in a browser, the **Code** tab in the mobile Claude app, the Desktop app, the terminal with `claude --cloud`, or a cloud scheduled task. If your team wants an organization-managed Claude to mention in Slack, Claude Tag is the product for that.